**Guessing which rules a script may touch**

To decide which of Claude's web access rules its automation could manage, a solar panel installer wrote a check: if a rule has no extra expression attached, treat it as editable. Some rules passed the check and still refused every change.

The check is too narrow. In the Claude Tag API (beta, Claude Enterprise organizations only), these rules are a Bundle's domain entries, each of which allows or blocks matching requests. An entry is read-only if it has any setting that this API can't set. Examples include:

* A condition, shown in `match.condition`
* A priority of its own, which changes its place in the order of precedence
* An approval requirement

That list gives examples only, so the automation should test the boolean `read_only` field directly. When it is `true`, an update or delete returns `400` with `domain_read_only`.